**Matching co-browsing needs to Zoom Cobrowse SDK features**

If an agent should scroll the customer's page, the feature is remote assist. Marking up the page by drawing, highlighting or using a vanishing pen falls under annotation tools, and concealing sensitive fields through CSS selectors is privacy masking. A session that carries on across browser tabs relies on multi-tab persistence, whereas recovery from a page refresh is auto-reconnection. Custom PIN codes with npm integration are BYOP, short for Bring Your Own PIN. The `zoom-cobrowse-sdk` skill of the partner-built Zoom plugin in anthropics/knowledge-work-plugins covers each of these Zoom Cobrowse SDK features.